**Breaking the prompt cache (Claude API)**

"Breaking the cache" in Claude API prompt caching most commonly comes from dynamic content in the system prompt or a tool description, such as a timestamp, a request ID or a user name. The prefix may look the same to a reader, but the cache key differs on every call and cache reads stay at zero. This Python anti-pattern never gets a hit, despite its `cache_control` marker:

```python
stamped = f"Current adjuster session started: {datetime.now().isoformat()}\n\n" + SYSTEM_PROMPT
system = [{"type": "text", "text": stamped, "cache_control": {"type": "ephemeral"}}]
```